**Decision guide: choosing a planning skill in the Automations.app PPC plugin**

PPC & Paid Media Skills - Automations.app, a plugin in the Claude marketplace, includes several skills for planning PPC (pay-per-click) and other paid advertising. The four questions below each point to one skill, based on how the plugin's listing describes it.

**Is the open question which channels to use?** Choose `ppc-channel-strategy`. It plans PPC and paid media across paid search, paid social, and retargeting, and it is intended for selecting channels, funnel roles, or first tests.

**Is the open question whom to reach and whom to leave out?** Choose `ppc-audience-segmentation`. It plans compliant prospecting, retargeting, exclusions, and audience tests. It does this planning without uploading lists.

**Is the open question how much to spend and when?** Choose `ppc-budget-forecast`. It builds media forecasts in low, base and high versions, along with budget allocations and pacing plans. It builds them without changing spend.

**Is the open question how to design an experiment?** Choose `ppc-ab-test-design`. It designs paid-media A/B tests, holdouts, and lift analyses, and its designs come with guardrails and predeclared decisions, meaning decisions stated in advance.

Some topics appear under more than one skill. Retargeting is one of the areas that `ppc-channel-strategy` plans across, and it is also one of the things that `ppc-audience-segmentation` plans. Testing appears in three places: first tests under channel strategy, audience tests under segmentation, and A/B tests, holdouts and lift analyses under `ppc-ab-test-design`.